# Design note: onboarding a mixed team to Agent Skills in the Claude API

Agent Skills extend Claude with specialized expertise, and our team will call them through the Claude API. This note fixes how each developer gets set up.

**Baseline for everyone.** Each person signs up for a Claude Console account at platform.claude.com or signs in to an existing one. Developers install the client SDK for their language, and those who work from the shell can use `curl` and `jq` instead. Basic experience with API requests is expected.

**Authentication.** Laptops use a sign-in through `ant`, Anthropic's CLI, because that is the recommendation for local development. The CI pipeline uses Workload Identity Federation, the option meant for CI and for servers with an identity provider.

**Installing the CLI.** The curl script covers macOS, Linux, and WSL, so it is our default:

```bash
curl -fsSL https://platform.claude.com/install/ant.sh | sh
```

Mac users may choose `brew install anthropics/tap/ant`. Anyone with Go 1.26.11 or newer can build from source, then make sure the directory holding the binary is on `PATH`:

```bash
go install github.com/anthropics/anthropic-cli/v2/cmd/ant@latest
export PATH="$PATH:$(go env GOPATH)/bin"
```

**First sign-in.** `ant auth login` launches the browser. Developers who belong to more than one organization are asked to select one the first time, and should pick ours. Workspace selection follows.